Claude's Google Calendar connector works with the calendar of a Google account that you sign in to, letting Claude answer schedule questions and add, change, or delete events there. It isn't the connector to choose for Outlook or Teams calendars. An organization that uses those calendars should turn to Claude's Microsoft 365 connector instead.